Every evening, Amara, a sound editor who also writes a little code, runs a cataloging utility on her laptop and pastes its output into Claude to find the takes she needs. The utility exists only on that machine, and she wants Claude to use it directly.

A local MCP server is the match. The Model Context Protocol (MCP) is Anthropic's open standard for connecting AI applications with tools and data sources, and an MCP server is the program that exposes tools, resources, and prompts to Claude. A local MCP server runs on the user's device, and its use cases are desktop integrations and local tools such as Amara's utility. She could expose the catalog search as a tool, meaning an action Claude can perform. The other type, a remote MCP server, is hosted on the internet and suits web services and cloud applications.